Priya, a dental hygienist, is going to be late and wants a polite note to her manager. She hesitates to ask an assistant because she doesn't want anything going out before she has read it. With the Claude iOS app, on any Claude plan, she does the sending herself.

She types, "Draft an email to my manager explaining that I'll be late to the morning meeting." Claude prepares the text and shows a preview as a message card in the conversation. Tapping the card opens the Mail app (or Messages, for a text) with the content already filled in. Priya reviews it, changes whatever she likes, and sends it as she normally would. No permission is required for this, since it uses the device's built-in sharing system, and Claude doesn't read her existing messages or emails.